"CMMS connector live" and "ERP live" are conditions that Claude for Manufacturing skills check against a system's state in the plant profile, not against its vendor name. The first is met when the CMMS (maintenance management system) line under `### Systems` says `live (custom)`, whichever CMMS the plant uses. The second is met when the ERP line says `live (supported)`, whether it names Oracle NetSuite or Infor M3. When a system's connector options at onboarding Step 12 were deferred, its line says `connector options not reviewed`.